**Using new brand voice guidelines without loading a file**

Freshly generated brand voice guidelines are present in the conversation where they were created, in addition to being saved at `.claude/brand-voice-guidelines.md` when a working folder is set. No file load is therefore required to put them to work in that conversation. A user can go straight from generation to creating content by running `/brand-voice:enforce-voice`, as the guideline-generation skill of Tribe AI's Brand Voice plugin describes.